A robotics simulation company wants its platform team to set up the places where agents run, while only two senior engineers may remove them. On Claude Platform on AWS, access is controlled by AWS IAM, and the environment lifecycle is split into separate actions under the `aws-external-anthropic` prefix, so the two groups can hold different permissions.

| Action | Route |
| --- | --- |
| `CreateEnvironment` | `POST /v1/environments` |
| `ListEnvironments` | `GET /v1/environments` |
| `UpdateEnvironment` | `POST /v1/environments/{id}` |
| `ArchiveEnvironment` | `POST /v1/environments/{id}/archive` |
| `DeleteEnvironment` | `DELETE /v1/environments/{id}` |

The platform team's policy allows `aws-external-anthropic:CreateEnvironment`, `aws-external-anthropic:ListEnvironments` and `aws-external-anthropic:UpdateEnvironment`. The senior engineers additionally receive `aws-external-anthropic:ArchiveEnvironment` and `aws-external-anthropic:DeleteEnvironment`. Updating and archiving both use `POST`, but they are different routes governed by different actions.